**Q: Say I finally get a pipeline working nicely in Claude Science. Do I have to explain it all over again next time, or is there a way to keep it?**

You can keep it. Any pipeline in Claude Science can be saved as a reusable skill, and every future session inherits it automatically. The same holds for your lab's preferred tool: link it with a connector, which brings an outside tool into the workflow, and future sessions inherit that connection too. Some material comes included. Claude Science offers fully sourced indication dossiers, along with a growing set of skills that, in Anthropic's words, "build the case behind every program."